**Finding out that a Managed Agents turn was refused**

A turn in the Claude API's Managed Agents beta can end because the model's response was refused; a safety classifier is one possible cause. The client learns this from the `session.status_idle` event, whose stop reason is `refusal`. For structured information about the stop, it reads a second field on that event, which holds a `category`, an `explanation`, and `type: "refusal"`. This field is `stop_details`, and code should allow for it being `null`, its value whenever nothing further is reported.